Claude Sheets, released in beta by Anthropic on November 10, 2026, turns a prompt into a spreadsheet. The user describes what they want, and Claude can build it with tabs, formulas, formatting and drop-downs. Anthropic's announcement gave two examples of what a user might ask for: a campaign tracker and a hiring budget.